An admin screen for a real estate listing service shows the instruction bundles that the team has uploaded for Claude. After a developer stopped sending the old beta header, the name column went blank and the filter for "our own uploads" matched nothing.

The bundles are Agent Skills, and the Skills API uses different fields once `anthropic-beta: skills-2025-10-02` is gone. Three edits are needed:

* The label `display_title` becomes `display_name`.
* The newest-version pointer `latest_version` becomes `latest_version_id`.
* Comparisons of `source` against a string become reads of `source.type`.

The filter broke because `source` was a string such as `"custom"` under the beta and is now an object, for example `{"type": "custom"}`. The pointer's value changes too: it holds a version ID like `"skver_01AbCdEfGhIjKlMnOpQrStUv"` where the beta returned an epoch-microsecond string.